**If I pick a budget for a Managed Agents session and it turns out wrong, am I stuck with that number?**

You can change it. When a Claude Managed Agents session was created with a `budget`, `sessions.update` can raise, lower or remove the cap, and it accepts the same budget shape as creation. This Python call (`anthropic>=0.121.0`) sets the cap to $5, as `amount` is in cents:

```python
client.beta.sessions.update(
    session.id,
    budget={"type": "limit", "max_list_cost": {"currency": "USD", "amount": "500"}},
    betas=["managed-agents-2026-04-01"],
)
```

Two limits apply. Lowering the cap to at or below what the session has already spent is rejected with a 400. A session that was created without a budget cannot gain one through an update.